**Comparison: Tool Defaults in the `anthropic_beta_agent` Resource**

In the Anthropic Terraform provider (public beta), the `anthropic_beta_agent` resource defines a Claude Managed Agents agent, and its `tools` list can hold several kinds of entry. Two kinds have a `default_config` block that sets toolset-wide defaults: `agent_toolset_20260401` and `mcp_toolset`, the entry for tools that come from an MCP server. The two blocks look alike but start from different permission policies.

| Setting in `default_config` | `agent_toolset_20260401` | `mcp_toolset` |
|---|---|---|
| `enabled` when not specified | true | true |
| `permission_policy` default | `always_allow` | `always_ask` |
| Policy attributes | `always_allow`, `always_ask`, `auto` | `always_allow`, `always_ask`, `auto` |

The permission default is the point of difference. Tools from an MCP server get `always_ask` unless the configuration sets another policy, while the agent toolset defaults to `always_allow`. A `custom` tool's `permission_policy` also defaults to `always_allow`.

For an MCP toolset, the three policy attributes are optional and have no nested fields in the schema. They are the same whether the policy is written in `default_config` for the whole server or in a `configs` entry for a single tool.

The Boolean `enabled` behaves the same way in both blocks. In `mcp_toolset`, it decides whether the server's tools are enabled by default, and it is true when left unspecified. One warning applies to both: removing `enabled` from the configuration keeps the current value rather than restoring the default, but editing or moving the list entry can reset it.